**Re-sync and Sync automatically**

**Re-sync** and **Sync automatically** are the two triggers that sync a plugin marketplace added in claude.ai organization settings, on a Team or Enterprise plan. A marketplace is the Git repository that lists the organization's plugins. **Re-sync** is manual: an Owner selects it and the marketplace syncs. **Sync automatically** is a setting: while it is on, the marketplace syncs when someone pushes to the repository's default branch. Nothing syncs on a schedule.